# A Walk Through the Charts of an Initiating-Coverage Report

A report built with the initiating-coverage skill, from the equity-research plugin in Anthropic's anthropics/financial-services GitHub repository, is meant to be visually dense, with 1 chart every 200-300 words. Task 4 (Chart Generation) supplies 25 required charts and up to 10 optional ones, and Task 5 (Report Assembly) embeds everything that was created. The required set is listed in six groups, taken here in the order that Task 4 lists them.

First comes the Investment Summary, which has a single chart. That is chart_01, Stock Price Performance, covering 12-24 months.

Financial Performance is next, with six charts. Three deal with revenue: chart_02 Revenue Growth Trajectory, chart_03 Revenue by Product and chart_04 Revenue by Geography. Two track margins, namely chart_10 Gross Margin Evolution and chart_11 EBITDA Margin Progression. The last, chart_12, is the Free Cash Flow Trend.

The third group, Company 101, has seven charts on the company's history, structure, products, customers, market size and competitive position.

Two short groups follow, each with two charts. Competitive & Market pairs chart_17 Market Share Breakdown with chart_18 Competitive Benchmarking. Scenario Analysis pairs chart_13 Operating Metrics Dashboard with chart_14 Scenario Comparison, which sets the Bull, Base and Bear cases against each other.

Valuation closes the list with seven charts. Adding the groups in order, 1, 6, 7, 2, 2 and 7, gives the 25 required charts.